**Expanding a path in place breaks later reasoning**

A file tool expands relative paths before running, and if it writes the expanded value back into the stored assistant turn, the next Claude API request carries altered history. Models with preserved thinking (Claude Fable 5.1 among them) check `thinking` blocks against earlier messages, so that change is an edit. The expanded arguments belong in a new object, as in this Python line where `expand` is the application's helper:

```python
run_args = {**tool_use["input"], "path": expand(tool_use["input"]["path"])}
```

The original `tool_use.input` is sent back as received, and assistant text blocks are likewise replayed without trimming.